Tokens for Anthropic-hosted Claude Code cloud sessions begin with `sk-ant-si-` and come from a separate signing key set, so a service verifying self-hosted session tokens must refuse them, along with anything else lacking the expected prefix. After that check, strip the prefix, because a JWT library should receive only the base64url header, payload and signature. In Python:

```python
PREFIX = "sk-ant-cc-"

if not raw.startswith(PREFIX):
    raise ValueError("not a self-hosted runner session token")
token = raw.removeprefix(PREFIX)
```

Here `raw` is the presented value of `CLAUDE_CODE_SESSION_ACCESS_TOKEN`, which always starts with `sk-ant-cc-`. Self-hosted environments are in public beta for Team and Enterprise plans.